**What states can a registered bucket be in? I can't tell whether "available" means Anthropic is already using it.**

It means Anthropic is not using it. An External Storage object in the Claude API (beta, `anthropic-beta: efs-2026-10-01`) is a bucket in your organization's own cloud account, and its `status.type` has one of four values:

| `status.type` | Meaning |
|---|---|
| `pending_configuration` | The storage isn't verified yet. |
| `available` | It is verified, no Workspace has it attached, and Anthropic doesn't use the bucket. |
| `active` | At least one Workspace has it attached. |
| `draining` | No Workspace has it attached. A Workspace can attach it again unless `removal_started` is true. |

A newly registered bucket begins in `pending_configuration`. Anthropic writes inference data to the bucket from each Workspace it is attached to, and attached storage shows as `active`.